**Q: I just deployed a new `scopes_supported` list for my MCP connector, tried signing in through Claude right away, and it's still using the old scopes. Did my deploy break something?**

Most likely you're seeing Claude's discovery cache. Claude caches two documents: your MCP server's protected resource metadata, which names your endpoint and its authorization server, and the authorization-server metadata that it points to. The cache is global and keyed by URL, with a staleness window of about five minutes by default. After you change `scopes_supported` or any other discovery field, allow about five minutes before Claude uses the new values. The refresh is lazy, so the new value gets picked up by the first authorization that successfully re-runs discovery once the window has elapsed.